**Dropping a hand-written refresh loop in Python**

A real-estate listing writer runs in an EKS pod. Its developer wrote a background thread that reads the pod's token from disk, trades it for Claude API access, and repeats before expiry.

The Anthropic Python SDK does this work through Workload Identity Federation. `IdentityTokenFile` supplies the Kubernetes-projected token from a path such as `/var/run/secrets/anthropic.com/token`, and the SDK performs both exchange and refresh:

```python
import os

import anthropic
from anthropic import IdentityTokenFile, WorkloadIdentityCredentials

client = anthropic.Anthropic(
    credentials=WorkloadIdentityCredentials(
        identity_token_provider=IdentityTokenFile(
            os.environ["ANTHROPIC_IDENTITY_TOKEN_FILE"]
        ),
        federation_rule_id=os.environ["ANTHROPIC_FEDERATION_RULE_ID"],
        organization_id=os.environ["ANTHROPIC_ORGANIZATION_ID"],
        service_account_id=os.environ["ANTHROPIC_SERVICE_ACCOUNT_ID"],
        workspace_id=os.environ.get("ANTHROPIC_WORKSPACE_ID"),
    ),
)

message = client.messages.create(
    model="claude-opus-5-6",
    max_tokens=1024,
    messages=[{"role": "user", "content": "Describe a two-bedroom flat"}],
)
```

Both helper classes are imported from `anthropic`. This file-based path works only inside a pod, and the projected token needs the audience `https://api.anthropic.com`. The thread can be deleted.